**Withholding a server from the coordinating agent**

In some setups only the worker needs an external service, and the agent directing it doesn't. Claude Managed Agents, currently a beta, handles this by omission: an agent can't use an MCP server that its definition leaves out. So the lead agent's definition says nothing about GitHub, and the session's vault still delivers the GitHub credential to the researcher's thread. What grants access is this pair of Python SDK arguments, given only when creating the researcher:

```python
mcp_servers=[{"type": "url", "name": "github", "url": "https://api.githubcopilot.com/mcp/"}],
tools=[{"type": "mcp_toolset", "mcp_server_name": "github"}],
```